A comparison that tracked only solve rate would have shown no difference between two consecutive Claude Opus versions, because they completed an equal share of Anthropic's 478 SWE-bench Pro coding problems. Cost per solved task is where they separated: the later version came in 14% lower, at the prices a Claude Platform customer is billed. Each figure rests on a single run at shipped defaults. The older model was Claude Opus 4.7, and the cheaper one was Claude Opus 4.8.